**Q: Why do Microsoft 365 connector tokens in our third-party Claude Desktop deployment last longer than an hour, and can we go back?**

Claude Desktop v1.49585.0 (2026-09-08) added `continuousAccessEvaluation` to the Microsoft 365 entry in `managedMcpServers` for third-party (3P) deployments, and it defaults to `enabled`. With it on, the bundled connector's sign-ins request Continuous Access Evaluation tokens from Microsoft, both through the OS sign-in broker and through the browser. Those tokens can live up to about 28 hours, but they are revoked within minutes when an administrator revokes sessions or when a tenant network policy no longer allows them. To go back, set `continuousAccessEvaluation` to `disabled`, which keeps standard one-hour tokens on every sign-in path.